**Three things that move under the user profile ID**

Reviewer access, the `safeguards-data/slab/` folder and the folder for responses to Safety Cases all follow a longer path when a customer holds their own Google Cloud Storage bucket for Enterprise Frontier Safeguards (EFS) on Claude Platform. Tell the customer to expect `<organization ID>/<user profile ID>/` wherever general EFS instructions show `<organization ID>/`. For Anthropic to read their Safety Case responses, the location is `<organization ID>/<user profile ID>/review-responses/`.